**Q: First time choosing an effort level. My app has Claude Fable 5.1 rewrite long manuals in one request. Which setting do I begin with?**

Begin with `high`. It's the recommended starting point, and for requests with long deliverables it's also the simplest approach on Claude Fable 5.1. Move up to `xhigh` or `max` only where your own measurements show better quality.

The higher levels carry a cost for this kind of job. At `xhigh` and especially `max`, Claude Fable 5.1 might draft much of the manual in its thinking and then write it out again as the reply, which adds waiting time and output tokens. If testing does justify a higher level, set `max_tokens` to cover the thinking as well as the reply.